**Consensus timing in the earnings-analysis skill**

The best-practices reference of the earnings-analysis skill, in Anthropic's anthropics/financial-services repository, sets a rule for consensus estimates, the expectations (from providers such as Bloomberg or FactSet) cited in a report's beat/miss analysis. The consensus used in an earnings update must be pre-earnings consensus. Post-earnings figures do not satisfy the check, which is one item in the skill's timeliness checklist.